`claude gateway --config <file> --check config` checks a gateway config file without starting the gateway. Claude Code 2.1.334 added it:

```
claude gateway --config <file> --check config
```

That release made two startup changes as well. A gateway start now reports a bad managed policy before it connects to Postgres. The Claude apps gateway also warns at startup when a managed MCP server holds a `${...}` placeholder that Claude Code would send as written.